Before an accounting firm can read a client's Ramp business in Claude, the client's Ramp admin has to grant read-only access, and that approval happens on the consent screen Ramp itself provides. Ending the connection is open to the firm whenever it chooses. Both rules describe how access works in NumbersGame Ramp (Numbers Game – Ramp), a plugin listed on the Claude marketplace.